# Engineering notebook: first run of our own worker on Google Cloud

**Goal for the day.** Show that an agent in Claude Managed Agents (beta) executes its tools on our machine when we go through Claude Models on Google Cloud (Anthropic managed).

**Morning.** I began installing the `ant` CLI on the worker host, then stopped. This platform doesn't use a prebuilt worker for self-hosted sandboxes. The worker, which claims queued sessions and runs tool calls locally, is ours to write, and it talks to the Environments Work endpoints directly. I started the one Tomás built and passed it the environment ID.

**Late morning.** The CLI went onto my laptop, where it belongs. Creating sessions and reading queue stats happen on my own machine and still require the `ant` CLI or the SDK. I had a Claude API key exported from another project and removed it. Calls from my machine use this cloud platform's credentials in place of a Claude API key, and the same would hold on Claude Platform on AWS with that platform's credentials.

**Afternoon.** I created a session on the self-hosted environment and sent this task:

```text
Write the output of "uname -a" to hello.txt in your working directory.
```

Out of habit I tried `cat /workspace/hello.txt` and found nothing. That path fits the `ant` worker started with `--workdir /workspace` on Linux, and `cat ~/workspace/hello.txt` fits the macOS equivalent. With a custom worker, the file is in that worker's working directory.

**Result.** `hello.txt` was there, and it described the worker host's kernel. The tool call ran on our machine.